Scheduled deployments and environment variable credentials both reached Claude Managed Agents on June 9, 2026. The first ran sessions on a cron schedule, which removed the need for developers to manage a scheduler themselves. The second was a new kind of vault credential that securely injected secrets into the agent's sandbox. It served CLIs, SDKs, and other services that authenticate through environment variables.